When each Claude Managed Agents session runs in a separate self-hosted sandbox, the developer has to deliver the session's credential to that sandbox. That step is unnecessary for an in-process worker, which takes the credential straight from the work item it claimed. For the sandbox-per-session pattern there are two routes. One is an explicit argument, spelled `work_secret=`, `workSecret` or `WorkSecret` in the Python, TypeScript and Go SDKs respectively. The other is forwarding the work-item secret as the `ANTHROPIC_WORK_SECRET` environment variable.